During a cleanup sprint, a developer on an email MCP server proposes renaming `receivedAt` to something shorter and dropping a field he considers unused. Clients can fetch the new definition whenever they like, he argues.

Existing subscribers may not have done so. In the MCP Events extension (SEP-3415, created 2026-10-05, for protocol revision `2026-07-28` and later), a subscription can outlive the `events/list` response it was created from. Servers SHOULD therefore evolve an event type's `inputSchema` (subscription arguments) and `payloadSchema` (delivered `data`) additively for as long as its `name` exists. New optional fields MAY be added. Existing fields SHOULD NOT be removed, renamed or retyped, and enums SHOULD NOT be narrowed.

He can add an optional field to `email.received`, while `receivedAt` keeps its name and its string type.